**Q: Which tools does sec-default stop a personal plugin from hiding at `tool.offer`?**

Claude Code's sec-default mod continues past the user tier (a person's installed plugins) for any tool whose provider tier is `prepend` or `append`. It does the same by name for a tool of a server that policy names or delivers, including one on `allowedMcpServers` that a person configured; for a tool of a plugin that policy seats or turns on, even one left in the `user` tier; and for every `mcp__` tool where the server file cannot be read. A person's plugin thus cannot keep from a model a tool it could not take off the pool. Other tools pass. Because `provider` here is the tool's, a person's plugin can still keep a built-in tool from the model inside an organization's agent.